A finance manager supporting an internal acquisitions team asks which numbers will appear in the three-year table for a target, since his colleagues care about research spending and how well the business turns profit into cash. The Financial Summary (3-Year) in S&P Global's Corporate Development (Corp Dev) tear sheet is similar to the one in the investment banking (IB/M&A) version, with added emphasis on R&D and capital efficiency. It has one column per fiscal year and ten rows: Revenue, Revenue Growth %, Gross Margin %, EBITDA, EBITDA Margin %, R&D Expense, R&D as % of Revenue, Capex, Free Cash Flow, and FCF Conversion (FCF/EBITDA). EBITDA is earnings before interest, taxes, depreciation and amortization, and FCF is free cash flow.